While auditing a runner host, Marek finds that a repository's `.git/config` names a file-watching helper and a custom signing program. He asks whether his team's clone and cleanup scripts would launch those programs.

On a Claude Code self-hosted runner (public beta on Team and Enterprise plans) at v2.1.280 or later, they wouldn't. For git in the `checkout` and `post-session` lifecycle hooks, the runner makes `core.fsmonitor` empty, so git runs no monitor program that a configuration file names. The settings `gpg.program`, `gpg.openpgp.program`, `gpg.x509.program` and `gpg.ssh.program` are paths that the runner sets, never values from a configuration file.

These settings cover only the hooks' git, not the session's own git. Other entries in that file, such as credential helpers and filter drivers, are still read and can run with the hook's privileges.